# API keys and connectors in Claude Science

Claude Science, a beta that needs a paid Claude plan, works through plugins, and some of them look things up on outside sites. When one of those services asks for an API key, there are three ways to give Claude access.

**A connector.** Some services let you sign in through a connector. Choose it whenever the service has one, because a connector doesn't put a key where code can read it.

**A saved key.** Claude keeps a list of sites in **Settings > Capabilities > Credentials**. For a listed site, you add the key on that page or on the card under Claude's reply. The key stays out of your messages.

Plugins determine which sites appear in the list, and you can't save a key for a site that no plugin lists. If the site you want is absent, add or turn on the plugin that covers it, allow the site if it's waiting after a plugin update, and remove it from your allowed websites. On Team and Enterprise plans, allowing and removing the site are an Owner's job. If the organization doesn't allow API keys for plugins, ask an Owner to turn on **API keys for plugins** in **Organization settings > Capabilities**.

**A key in a file.** With no connector available, and only if you accept the risk, Claude can read a key from a file on your own compute, meaning a machine that you connected to run code. Claude asks first and then explains how to save the key. This route isn't recommended: any code able to read the file, a malicious package included, could send the key to any site it can reach. Use a limited-access key that you can revoke, and never paste it into the chat.